How much can one call to Claude carry? For two APIs, the answer quadrupled on October 28, 2026: a request that previously had to fit within 32 MB could now be as large as 128 MB. A 100 MB request, for example, fit under the new figure and not under the old one. This limit is the maximum request size, and the raise applied to the Token Counting API and the Messages API on the first-party Claude API.